The AWS side is finished, and a two-person startup's only engineer now needs a code repository where the agent can pick up work, along with the credentials its automation requires. In Anthropic's Long-Horizon Coding Agent demo (archived, built for AWS re:Invent 2025), the agent builds applications from GitHub issues, so the LEARNINGS.md checklist has a GitHub setup stage for each new fork.

She first creates the target repository, written `<GH_OWNER>/<GH_REPO>` in the checklist, for example `myorg/myapp`. Next she uploads all `.github/workflows/*.yml` files to it. Then she sets four repository secrets:

- `AWS_ACCESS_KEY_ID`
- `AWS_SECRET_ACCESS_KEY`
- `AWS_AGENTCORE_ROLE_ARN`
- `GITHUB_TOKEN`

The last one, `GITHUB_TOKEN`, is usually auto-provided. Repository variables and labels follow as separate checklist items.